A team running a recipe-rewriting app on the Claude API wants a smaller bill at the same quality. They have an eval, and their first test of a newer model at low effort just cleared their quality floor. What should they run next?

An eval-driven cost search treats the options as a grid: rows are Claude model tiers, and columns are effort levels rising to the right. Each cell is one model at one effort. When the cell at tier k and effort e passes, it becomes the incumbent, the best answer so far, and its cost is recorded as c*. The team drops the rest of that tier's row and steps down one tier. From then on they enter only cells whose projected cost is under c*. A cell projected above it is left unrun, since at that price it could not replace the incumbent.